# Anatomy of a plugin upload in the Plugins API

An upload is what a Claude Enterprise organization sends to the Plugins API when it creates a plugin (`POST /v1/organizations/plugins`) or adds a version to one (`POST /v1/organizations/plugins/{plugin_id}/versions`). Both calls follow the same rules and need an Enterprise Admin API key with the `write:plugins` scope. Claude Console organizations and organizations with HIPAA readiness enabled cannot use this API.

**The container.** You send either a set of individual files or one archive. The archive is always a ZIP file, named with a `.zip` or `.plugin` ending, and it may place everything inside one top-level folder. Only DEFLATE and STORE compression are accepted. Encryption and symbolic links are refused.

**The manifest.** Exactly one manifest describes the plugin, and it lives at `.claude-plugin/plugin.json`. It must declare a `name` of up to 64 characters. `displayName` is also capped at 64 characters, and `description` at 500.

```json
{
  "name": "sales-briefs",
  "displayName": "Sales Briefs",
  "description": "Prepares account summaries before customer calls."
}
```

**The skills.** A skill is defined by a `SKILL.md` file, found in `skills/` or in a path that the manifest lists under `skills`. Its YAML frontmatter must be valid and must supply `name` and `description`:

```yaml
---
name: account-summary
description: Summarizes an account's recent activity.
---
```

Neither value may include XML tags such as `<example>`, and each skill's name must be unique within the plugin.

**What stays out.** Nothing in the upload may have a file name ending in `.zip`, though packaged MCP servers (`.mcpb` and `.dxt`) are allowed. A top-level `bin/` directory cannot hold any file, so executables belong in a different directory.